**Q: My role has `redshift-data:*`, yet the Amazon Redshift Data API keeps throwing a `ValidationException` about credentials. I suspect I'm missing a separate permission for fetching the database credentials. Sound plausible?**

Yes, that is the usual cause. The `redshift-api` skill reference in Anthropic's claude-tag-plugins repository says a `ValidationException` about credentials usually means the `redshift-data:*` permission is present but the credential-retrieval permission is missing.

Which one to add depends on how you connect. A provisioned cluster with `DbUser` needs `redshift:GetClusterCredentials` (or `GetClusterCredentialsWithIAM`). Serverless needs `redshift-serverless:GetCredentials` on the workgroup ARN, and a Secrets Manager secret needs `secretsmanager:GetSecretValue` on the secret ARN.